MCP (Model Context Protocol) server prompts, the pre-built instructions that a server offers to its clients, exist to raise output quality. A user who wants a document reformatted could type "convert report.pdf to markdown" to Claude and get decent results. That same user will probably get much better output from a specialized formatting prompt that the server's authors have engineered carefully and tested thoroughly. The prompt improves a task that users could already accomplish by themselves.